The lead-finder skill in Anthropic's Small Business plugin applies a cutoff to its ranked prospect list: any lead scoring below 4 does not go on the list at all. The score is a weighted blend of profile fit, current buying signal and reachability of the decision-maker, each rated 0 to 10. The skill's scoring guide explains that including weak rows to reach a target count is the fastest way to make the ranking meaningless, and that "the ranking is the product."